**Okta compared with AWS, Google Cloud and Kubernetes as an identity source**

Okta, used as the identity provider for Workload Identity Federation (WIF) to the Claude API, puts nothing inside the workload's runtime. AWS, Google Cloud and Kubernetes are platform-native providers: each makes a token available locally, through a projected file or a metadata endpoint. With Okta, the workload performs two steps in its own code. It requests a JSON Web Token (JWT) from Okta's token endpoint, and it gives that JWT to the Anthropic SDK as the identity token, which is then exchanged with Anthropic for a short-lived access token.